**Q: I've been writing integrations for years, and this time I want HTTP or SDK code that calls the API directly. My read is that the Preset CLI Skills plugin is the wrong tool for that. Am I right?**

Yes. The Claude marketplace listing for Preset CLI Skills says to use the plugin only for CLI workflows, meaning command-line work driven by the `sup` CLI. It rules out two uses by name. One is your case: the plugin should not serve "as a substitute for direct API calls when the user wants HTTP/SDK code." The other is MCP-only work, where a task is done entirely through MCP. Save the plugin for explicit shell, scripting and CI/CD workflows that run on `sup`.